After an upgrade, Priya's build-monitoring bot started posting blank messages to her team's channel. Three background jobs would finish and queue up, and the bot posted two empty replies followed by one real one.

The cause was a change in the TypeScript Claude Agent SDK. Version 0.3.274 changed queued background-task completions to share one model call. Each completion still gets its own `result` message, but all except the last are empty and carry `num_turns: 0`.

Her bot assumed that every `result` had text worth posting. She can still count one `result` per completed task, because that number did not change. For display, she skips the empty results with `num_turns: 0` in such a group and posts the last one, which is the only one that is not empty.